A custom tool in Claude Managed Agents (beta) is a tool that your own application executes. Permission policies, the settings that control which tool calls can run, cover custom tools just as they cover the agent toolset and MCP toolsets. In the API, a custom tool defaults to `always_allow`, the policy under which calls run without a check. Since execution happens in your code, your application should check each custom tool call's outcome before running the tool. Some permission behavior differs on Amazon Bedrock.